**Code review: caching tool schemas for the Claude API (Python)**

A pull request enables prompt caching, the Claude API feature that stores repeated request content so later requests can read it back. The submitted change is:

```python
if tools:
    tools[-1]["cache_control"] = {"type": "ephemeral"}
    params["tools"] = tools
```

**What is correct.** Both the placement and the value are right. Tool schemas are cached by putting `"cache_control": {"type": "ephemeral"}` on the last tool in the list, and this code does work.

**Requested change.** The assignment modifies the original tool definition. If someone reorders the tools later, the marker stays attached to a tool that may no longer be last. Copying the list and its final entry leaves the originals untouched and avoids that problem:

```python
if tools:
    tools_clone = tools.copy()
    last_tool = tools_clone[-1].copy()
    last_tool["cache_control"] = {"type": "ephemeral"}
    tools_clone[-1] = last_tool
    params["tools"] = tools_clone
```

Two copies are made here: one of the list and one of the last tool schema.

**Keep the definitions stable.** The cache tolerates no differences. Editing a single character in the tools invalidates the whole cache for that component, and the same rule applies to the system prompt. Tool definitions should be identical from request to request for this change to pay off.

**Room for more breakpoints.** A cache breakpoint is a spot marked with `cache_control`, and one request may contain several. Their order matters: tools come first when provided, the system prompt follows when provided, and messages come last. A follow-up change can add a breakpoint on the system prompt alongside this one.